# Worked example: four people join a Claude for Government organization

Claude for Government gives a joining person the first seat tier that applies from this list:

1. The tier that one of their directory groups is mapped to.
2. The tier marked **New members start here** on the Tiers page.
3. The tier that has a **Limit** (an allocated number of seats), a free seat, and the lowest **Sort order**.

Suppose an organization has three tiers. Tier A is mapped to the directory group Analysts, Tier B is marked **New members start here**, and Tier C has free seats throughout.

**Priya** belongs to Analysts and joins while Tier A has room. Rule 1 applies, so she lands on Tier A.

**Marcus** is in no mapped group, and Tier B has room. Rule 2 places him on Tier B.

**Dana** is new from the directory, belongs to Analysts, and arrives after Tier A has filled. She gets no seat, although Tier C has space, because a full mapped tier does not pass a person on to another tier. Since a full tier is the cause and she is new from the directory, she isn't added to the organization yet.

**Leo** is not a new directory user, is in no mapped group, and joins when Tier B is full. A full marked tier behaves like a full mapped tier, so Leo gets no seat either. His status is **Unassigned**, which means he has no model access.

Rule 3 would have mattered for Marcus only if no tier had carried the **New members start here** mark.